During a run, Claude Fable 5 might learn something that refines a lesson it stored earlier, discover that an old note was mistaken, or come across a fact that is already written in the repository. Each case has a prescribed response. The refinement goes into the existing note, not into a second copy. The mistaken note gets deleted. The fact held by the repo, like anything in the chat history, is not saved. The recommended prompt for a memory system, the place where the model records lessons across runs, states all three rules.